Ten minutes for a working profile, and a month of use for one that reads as though the user wrote it: that is the expectation set for corporate counsel at the end of setup in Anthropic's corporate-legal plugin. The same message explains that when a skill produces something that seems wrong, the cause is usually a tunable position in the practice profile (the plugin's record of the user's house approach), and that the output itself will name it. Claude is told to deliver this message after writing the profile, in the plugin's cold-start-interview skill in the claude-for-legal repository.